**Q: MCP "earliest removal": hard cutoff?**

It is not a fixed removal date. In the Model Context Protocol (MCP) specification, the earliest removal of a Deprecated feature marks only the point when that feature becomes eligible for removal. Whether it actually comes out is a Core Maintainer decision, taken during release preparation, and it may happen later.

Take Roots, whose earliest removal is the first revision released on or after 2027-07-28. That revision is the first one that could drop Roots, but the Core Maintainers may leave it in for longer. The possible delay does not shift the migration target: existing implementations SHOULD still migrate before the earliest removal, and new implementations SHOULD NOT adopt a Deprecated feature.